An end customer's standing in an Anthropic program such as the Cyber Verification Program is reported on their Claude API user profile, the record you create for each end customer. The status comes from Anthropic and not from your create request, and attributing requests to the customer works without it. Look in the `programs` field, which covers each program the API reports and appears as `"cyber": null` in a sample newly created profile.